A client nervous about markets is likely to ask how much the portfolio could drop, and her advisor, Ken, wants risk figures he won't overstate. The portfolio analytics block in the `/pre-meeting` template of Anthropic's Claude for Financial Advisors plugin supplies up to three lines.

Volatility and risk drivers gives what the read returned, marked within or outside the reference, meaning the yardstick named in the Data Note. Stress test impact lists results worst first, ranked against the benchmark where one was named; these are hypothetical shocks on current holdings, not a forecast. Allocation versus closest model gives the platform's nearest match by name, equity split, risk profile and link, which is its match and not a judgment that the household's split is right. Each line is omitted independently when its read is unavailable, and the block is omitted when no analytics ran.